**Three kinds of learner driver**

A driving-theory app built on Claude has request timestamps for every study session, and its developer must decide how long repeated context should stay stored.

Prompt caching on the Claude API offers a 5-minute default and a 1-hour duration. To choose, count the gaps between consecutive requests within a conversation and apply the rules that hold for any model:

- Learners who rattle through questions seconds apart: 5-minute default.
- About 1 gap in 20 or more lasting between 5 minutes and an hour, with few beyond an hour: 1-hour duration.
- About 60% or more of the pauses longer than 5 minutes also running past an hour: 5-minute default.

Check the model before settling. Claude Opus 5.5, Claude Sonnet 5.5, Claude Fable 5.1 and Claude Fable 5.2 have their own rules, some favoring extra requests that keep the 5-minute cache warm, and a rule naming the model takes precedence.